**List Memories on Google Cloud (Anthropic managed)**

List Memories, the beta endpoint that lists the text documents in a memory store, is reached at `claude.googleapis.com` on Google Cloud (Anthropic managed). The URL carries the project, the location `global` and the workspace ID, followed by `/invoke` and the usual route. Authorization is a bearer token printed by `gcloud`, sent along with the version and beta headers.

```bash
curl https://claude.googleapis.com/v1/projects/$ANTHROPIC_GOOGLE_CLOUD_PROJECT/locations/global/workspaces/$ANTHROPIC_GOOGLE_CLOUD_WORKSPACE_ID/invoke/v1/memory_stores/$MEMORY_STORE_ID/memories \
    -H 'anthropic-version: 2026-10-21' \
    -H 'anthropic-beta: agent-memory-2026-07-22' \
    -H "Authorization: Bearer $(gcloud auth application-default print-access-token)"
```